**Server-side compaction for Opus 4.6**

Server-side compaction handles context management automatically, without any SDK-level configuration. For that reason the Claude Cookbook recipe "Automatic context compaction" (published November 24, 2025) recommends it for Opus 4.6 over SDK-based compaction. The SDK-based form is the one that the Anthropic Python SDK provides through its `compaction_control` parameter, which summarizes the conversation history when token usage exceeds a threshold. That form remains useful with an older model or when a different, cheaper model should write the summary.